**Header–body validation in SEP-2243**

Header–body validation is the check that SEP-2243 (a Model Context Protocol proposal created 2026-02-04) places on servers using the Streamable HTTP transport. Any MCP server that processes the message body MUST confirm that each mirrored header value equals the corresponding value in the request body, decoding the header first if it is Base64-encoded. A failed check means the server MUST answer with HTTP `400 Bad Request`. A server that simply forwards the body is outside this requirement. The SEP is Final and historical, and the current MCP specification governs.